**Once GitHub's identity token has gone stale partway through a job, am I stuck until the next run? We call the Claude API via WIF.**

You can request another at any point. The identity token expires about 5 minutes after GitHub issues it, but the endpoint that hands it out, `ACTIONS_ID_TOKEN_REQUEST_URL`, stays valid for the entire job. With Workload Identity Federation (WIF), the Anthropic SDK rereads `ANTHROPIC_IDENTITY_TOKEN_FILE` whenever it refreshes its access token. If the GitHub Actions job runs longer than the Anthropic token's lifetime, repeat this fetch periodically or wrap it in a background loop:

```bash
curl -sS -H "Authorization: Bearer $ACTIONS_ID_TOKEN_REQUEST_TOKEN" \
  "$ACTIONS_ID_TOKEN_REQUEST_URL&audience=https://api.anthropic.com" \
  | jq -r .value > "$ANTHROPIC_IDENTITY_TOKEN_FILE"
```